Sam is a freelance developer building a small app for a yoga studio's class recordings. He has just added a video plugin to Claude and wants his project wired up and proven to work before he writes any features.

The VideoDB plugin from the Claude marketplace includes a /setup command for this first step. It sets up VideoDB in the current project and covers three pieces: the SDK (the software development kit), the API key, and the hosted MCP server, where MCP stands for Model Context Protocol.

After those three pieces are in place, /setup verifies the connection. That final check answers Sam's concern directly, since he learns whether the project can reach VideoDB before he tries the plugin's other commands, such as /transcript or /clip, on the studio's videos.